What happens to the old configuration when a developer gives a Claude Managed Agents agent a different system prompt? It is left untouched, and the change arrives as a new version of the agent. The same holds for any update that actually changes the agent, such as one made from Ruby with `client.beta.agents.update`. This behavior follows from the rule that the agent object is immutable per version.